During a live demo at a coffee roaster, a developer publishes a cupping-notes extension and tries to switch it on for Claude straight away. The request fails with `400`:

```text
plugin_ids: names a Plugin that is not available to the organization
```

In the Claude Tag API (beta, Claude Enterprise organizations only), this is `plugin_not_available`, returned when a request adds to a Bundle an ID that names no plugin you can add. Timing explains this case. An uploaded plugin goes through a content scan, so when the error arrives right after the upload, retry once that scan finishes. If the plugin isn't newly uploaded, take each ID listed in `error.details.plugin_ids` and check it against the conditions for adding plugins.